**"Return only a JSON object, no other text" and Claude citations**

"Return only a JSON object, no other text." is the kind of instruction to avoid when the Claude API citations feature is enabled, whether it appears in the system prompt or in a user prompt. It raises no error and the request succeeds. The risk lies in the result, which might contain few citations or none. For structured data with a citation per value, the prompt should request one line per field, which code then parses.